Half of a script works at a coworking-space operator. It reads today's security results with no trouble, but the developer now wants it to pull the history of sign-offs too, and her key was scoped only for the first job.

Comparing the two is the Security posture check in the Compliance API, and it touches two sources. The Security posture endpoint returns current results and needs `read:compliance_org_data`. The Activity Feed holds attestation (sign-off) activities and needs `read:compliance_activities`. The credential is a Compliance Access Key, and it must cover the organization being checked.

She can meet the requirement in either of two ways:

- A key with both `read:compliance_org_data` and `read:compliance_activities`.
- A key with `read:org_audit`, which is enough for both reads.

Her current key has only `read:compliance_org_data`, so it lacks access to the Activity Feed.